A crash report shows a missing-timestamp error in a poetry-workshop app. Its code assumed that everything arriving from the agent's live connection had a time attached, and a few items did not.

Claude Managed Agents distinguishes persisted events from previews. Every persisted session event has three fields: `id`, `type` and `processed_at`. The last is an ISO 8601 timestamp set when the event finishes processing, so on most events that the app itself sends it is `null` while they are still queued behind earlier ones.

The preview events `event_start` and `event_delta` are different. They exist only on the stream, and of that metadata they carry only the `id` of the event that they preview, with no ID of their own. The app should not expect `processed_at` on them, and it can use that `id` to match each preview with its event.